To control which features each group of members can use, an organization on a Claude Enterprise plan assigns custom roles to those groups. The baseline permissions of an individual member come from a different place: whether that person holds the User, Admin, Owner or Primary Owner role. These two layers together form the role-based access of Claude Enterprise.